Picking up only new events on each run means remembering a position and knowing when to stop. With the Compliance API, results arrive newest first, with activity ID as the tiebreaker for equal `created_at` values. The reader pages forward by `before_id`, stops at the response where `has_more` is `false` because real time has been reached, and stores that response's `first_id` as its new cursor. This pattern is the cursor-driven incremental read of the Activity Feed.